A junior associate copied the statute references for a demand letter from an old firm template and assumes they can go out as they are. The cease-desist skill in the ip-legal plugin, part of Anthropic's claude-for-legal repository, does not accept that assumption. It treats every `[CITE:___]` placeholder, and every cite carried over from a template or from provided authority, as unverified until it has been run through a citator.

Before the cease-and-desist letter is sent, each cite must be verified as good law on a legal research platform. The skill's stated reason is that "Fabricated or misquoted cites in sent assertion letters are professional responsibility exposure." For the associate, the template's citations need the same check as the empty placeholders.